For the cheapest possible run of Anthropic's internal defect-search benchmark on Claude Managed Agents, a smaller model beat a larger one with its effort turned down. Spending $25 USD per run on Claude Haiku 5.5 alone returned mean F1 0.577, while spending $38 USD on the larger model returned only 0.489. Claude Sonnet 5.5 alone, at $103 USD, delivered 0.760. The weak setting was Claude Opus 5.5 at `low` effort, far beneath the same model's 0.827 at `medium` ($200 USD) and 0.850 at `high` ($236 USD).